**Code review: a Python function that sums tokens from exported Claude spans**

The function under review reads OpenTelemetry spans that the Claude API and the Anthropic SDK sent to the team's observability platform. Its first version summed usage on every span and then added the prompt cache attributes. The row layout and the `has_api_spans` helper belong to the application.

```python
API_SPANS = {
    "anthropic.model_request",
    "anthropic.compaction",
    "anthropic.session.outcome_evaluation",
}

def count_tokens(spans, has_api_spans):
    seen, total = set(), 0
    for s in spans:
        key = (s["trace_id"], s["span_id"])
        if key in seen:
            continue
        seen.add(key)
        a = s["attributes"]
        sdk_only = (s["name"] == "anthropic.messages.create"
                    and s["kind"] == "CLIENT" and not has_api_spans(s))
        if s["name"] in API_SPANS or sdk_only:
            total += a.get("gen_ai.usage.input_tokens", 0)
            total += a.get("gen_ai.usage.output_tokens", 0)
        if sdk_only:
            total += a.get("anthropic.usage.compaction.input_tokens", 0)
            total += a.get("anthropic.usage.compaction.output_tokens", 0)
    return total
```

**Span filter: approved.** A single request's tokens can show up on several of its spans. Only the three API span names count, along with the SDK's `CLIENT` span when the request has no API spans.

**Compaction: approved.** If the API compacts the context of a request that is counted from the SDK client span, the two `anthropic.usage.compaction` values must be added to that span's input and output tokens.

**Cache attributes: correctly removed.** Tokens read from and written to the prompt cache are already part of `gen_ai.usage.input_tokens`.

**Duplicates: approved.** A retried delivery can send a span again. The team's platform does not remove repeats, so the key of trace ID plus span ID is needed.

**Change requested.** Do not label the result as total API usage. Span delivery is best effort, and a caller that turns off the sampled flag in its `traceparent` header leaves out its request's spans. The Usage and Cost Analytics API counts those requests as well, typically within 4 hours.